To download and sync memory stores, and to do the rest of its job, a worker in a per-session Claude Managed Agents container on a self-hosted environment needs a credential. The orchestrator supplies a per-session one, taken from the `secret` field of the work item. No other session's sandbox should receive it, and logging code must leave it out. Inside the container, the variable carrying it is named `ANTHROPIC_WORK_SECRET`.